The IAM actions reference for Claude Platform on AWS, at `https://platform.claude.com/docs/en/api/claude-platform-on-aws-iam-actions.md`, maps API capabilities to the permissions they require. IAM is the AWS permission system, and it governs access to API capabilities on this platform. For each capability, the reference supplies the action names, the resource ARNs (AWS identifiers for resources) and example policies.